**My pause limit never triggers. I put `pauses := 0` at the top of the `for` body. What's wrong?**

Declared there, the counter is reset to zero on every pass, so it can never exceed 1. Anthropic's example manual tool loop for the Claude Go SDK declares it once, before the loop:

```go
pauses := 0
for {
    // call client.Messages.New, append resp.ToParam(), print text
    if resp.StopReason == anthropic.StopReasonPauseTurn {
        pauses++
        if pauses > 5 {
            log.Fatal("turn still paused after 5 resumes")
        }
        continue
    }
    pauses = 0
    // handle tool_use, otherwise break
}
```

Each `pause_turn` response (a server-side tool at its iteration limit) adds one. The sixth consecutive pause aborts, so a turn gets at most 5 resumes in a row. Any response that isn't paused sets the counter back to 0.